The `cocounsel-legal:deep-research` skill, which runs Westlaw Deep Research for the CoCounsel Legal plugin, has one stated prerequisite: the `cocounsel-legal` MCP server must be connected. The skill instructs Claude to verify that the server is available before starting any research. If the server is not connected, Claude is told to inform the user and stop.